A pull request for a birdwatching field-guide app draws one comment: the empty wildcard branch looks like dead code, since the app only ever handles reasoning and answer text from Claude Opus 5.6. The reviewer proposes deleting it.

The branch has to stay. In the Claude API Rust SDK (in beta), `ContentBlock` is the type of each entry in `message.content`, and the API can add variants to it. For that reason every `match` on `ContentBlock` needs a catch-all arm, however many variants are listed by name:

```rust
use anthropic::types::messages::ContentBlock;

for block in &message.content {
    match block {
        ContentBlock::Text(block) => println!("Identification: {}", block.text),
        ContentBlock::Thinking(block) => println!("Notes: {}", block.thinking),
        _ => {} // always required: the API can add variants
    }
}
```

An empty body is enough. A short comment like the one above explains the arm to the next reviewer.